An entry read back with its JSON keys in a different order is not a contract violation: Postgres `jsonb` reorders keys, so avoid byte-for-byte comparison of entries. The same store has no limit on table growth, which calls for a retention job of the form `DELETE WHERE mtime < ...`. Its `asyncpg` pool should be no smaller than the number of concurrent sessions you expect and should be kept apart from request handlers that hold connections. These points apply to production use of the Postgres reference `SessionStore` adapter in the Claude Agent SDK for Python.